**Why Claude doesn't use a newly registered Claude Tag gateway**

An admin can register a Claude Tag gateway, create a bundle for it in the **Connect a gateway** dialog, and still see no channel using it. Such a bundle has no places until someone picks them. Claude calls the gateway, your service in front of internal systems, only in channels covered that way, and channels with guests and Slack Connect channels have limits of their own. The setting that governs the gateway's reach is where its access bundle applies.